Shared request builders often attach default settings to every call, and some of those defaults should not reach Claude Haiku 5.5. For this model, behavior is guided by what the prompt says, and a migration from Claude Haiku 4.5 strips the sampling settings out of the Messages API request. A search of the codebase for three names finds the fields to take out: `temperature`, `top_p` and `top_k`, the sampling parameters.